**Mystery bug: how do I stop the agent settling on its first guess?**

*Claude Code finds one believable cause and quits looking. Fix?*

Make teammates argue, using an agent team (experimental, enabled with `CLAUDE_CODE_EXPERIMENTAL_AGENT_TEAMS=1`). Investigating in sequence causes anchoring, where the first theory explored biases later work. Independent teammates attacking each other's ideas counter that:

```text
Users report the app exits after one message instead of staying connected.
Spawn 5 agent teammates to investigate different hypotheses. Have them talk to
each other to try to disprove each other's theories, like a scientific
debate. Update the findings doc with whatever consensus emerges.
```

A theory that withstands this debate is much more likely to be the true root cause.